**Do I have to switch on tool search in Claude Code? And can I force it on an old model?**

You don't need to enable it. Tool search, which defers MCP tool definitions and lets Claude discover them on demand, is the default. Claude Code uses it with Claude Opus 4, Claude Sonnet 4, Claude Haiku 4.5, and later models. Google Cloud's Agent Platform has a higher floor of Opus 4.5, Sonnet 4.5, Haiku 4.5, and later.

Forcing it on an older model won't work. With models that predate those, every MCP tool is loaded upfront, and setting `ENABLE_TOOL_SEARCH=true` leaves that unchanged.